monday, an AI workspace offered through the Claude Marketplace, names five kinds of teams as its users. According to its marketplace listing, these are PMO, IT, marketing, finance and operations teams, and the listing says they use it across the enterprise. The same sentence of the listing calls monday "the AI workspace for getting the big things done".